A university support technician, Ingrid, schedules a transcription bot to enter a Zoom lecture a few minutes early. It fails, even though the meeting number, password and token are all correct. The professor has simply not arrived yet.

The Meeting SDK Bot (Linux) guide in the partner-built Zoom plugin, in anthropics/knowledge-work-plugins, marks this condition as critical. The bot joins "on behalf of" a Zoom user with that user's OBF token, and the guide calls this user the owner. According to the guide, the bot cannot join until the owner is present in the meeting, and this is why retry logic is essential.

Since Ingrid's bot uses the professor's OBF token, a single early attempt is not enough. It must keep trying until the professor appears. The guide's defaults allow 5 attempts (`join_retry_attempts`) spaced 60000 milliseconds apart (`join_retry_interval_ms`).